Four strings make up the set of error codes for a code execution tool result in the Claude Messages API. They are `"invalid_tool_input"`, `"unavailable"`, `"too_many_requests"` and `"execution_time_exceeded"`. Code that branches on this error value therefore has four cases to cover. The type that defines the set is named `CodeExecutionToolResultErrorCode`.